**Who actually runs Claude Platform on AWS, and can we get there from Bedrock?** *We've been on Amazon Bedrock's `bedrock-runtime` endpoint for a while, and my manager wants a short comparison.*

Anthropic operates Claude Platform on AWS, and that is what sets it apart from Claude on Amazon Bedrock. Two other points belong in your comparison. Billing goes through AWS Marketplace, and feature access is typically same-day. Keep the word "typically" in your write-up, since same-day access is the usual case and isn't stated as a guarantee.

As for getting there, a migration guide exists for existing Bedrock users, so your team has a documented path to follow if you decide to move.